**Log warning `Google issued an access token that expires in <N>s` in Claude apps gateway**

The warning `upstream <name>: Google issued an access token that expires in <N>s` appears in the Claude apps gateway log for an upstream (a provider the gateway sends model requests to) whose Google credentials file has type `external_account`. Requests keep succeeding until that access token expires. After that they fail, unless the token that `credential_source` points to was renewed first. If a process writes that token to a file, have it write a new one more than five minutes before the old one expires.